**Q: If we plan a look at the data partway through the trial, my understanding is that Anthropic's clinical-trial-protocol skill keeps the sponsor blinded. Is that right?**

Yes, and the investigators stay blinded too. When interim analyses are planned, section 9.4.6 of a protocol drafted with the clinical-trial-protocol skill (from Anthropic's life-sciences repository) assigns them to the DSMB, the data and safety monitoring board. The DSMB conducts the analyses and then recommends one of three courses: continue, modify or terminate the trial. The skill also sets a reporting rule for a trial that stops early. In that case, the reason for stopping, the results and the analyses conducted are all reported.